**35 U.S.C. §289 design patent damages**

Section 289 sets design patent damages as the infringer's total profits on the "article of manufacture," which can be the whole product or a component. The infringement-triage skill (ip-legal plugin, anthropics/claude-for-legal) cites *Samsung Electronics Co. v. Apple Inc.*, 580 U.S. 53 (2016), for this point. The analysis is separate from the reasonable-royalty or lost-profits analysis used for utility patents. The skill tells Claude to flag §289 damages but not to compute them, because that is specialist work.